A remote cardiac monitoring team goes live at 9:00. The plan is for an engineer to click through Anthropic's patient-data agreement at 8:55 and open the traffic five minutes later.

That plan has two problems. Anthropic's standard Business Associate Agreement (BAA), which enables HIPAA readiness from the Claude Console, must be accepted by an authorized legal representative of the organization. HIPAA readiness controls can also take up to an hour to apply after acceptance.

The sequence on the Console's **HIPAA compliance** card is to download the BAA and the HIPAA Implementation Guide, then accept the agreement. Each step becomes available only after the prior document is downloaded. The enablement is bound to the exact BAA version downloaded, and it is permanent: an administrator can't disable it. The team should have its representative review and accept at least an hour before any patient readings are sent to the Claude API.